**Can I attach `input_examples` to the browser tool, or let code execution call it? I'd like to treat it like my other tools.**

Neither works. The browser use tool is a client toolset: a single Anthropic-defined entry in `tools` that gives Claude many member tools, which your application executes. Client toolsets don't support several options, and the Claude API returns `invalid_request_error` when the `browser_toolset_20260801` entry has any of these:

- a `name`
- `strict: true`
- `input_examples`
- `defer_loading` on the entry itself
- a code execution caller in `allowed_callers`

The rejection happens before Claude runs. A valid minimal entry holds only the type:

```json
{ "type": "browser_toolset_20260801" }
```

`defer_loading` is accepted in a member's value inside `configs`, provided all enabled members have the same value.